Eleven tools, grouped here by the first word of their names, make up one commerce data plugin in the Claude marketplace. Six begin with "get": `get_context`, `get_dashboard_details`, `get_dimension_values`, `get_view_details`, `get_metrics` and `get_custom_dimension_details`. Two begin with "list," namely `list_dashboards` and `list_dimensions`. Another two begin with "generate": `generate_report` and `generate_app_report_link`. The remaining one is `rate_report`. This set of tools belongs to Polar Analytics.